Three candidate strings are proposed for a selector that lets users pick an agent from a dropdown, where the option runs on Claude Managed Agents (beta). "Claude Cowork Agent" must be rejected, and "Claude Code Agent" must be rejected as well, since both are on the not-allowed list in Anthropic's branding guidelines. The remaining candidate passes and is also the preferred choice for dropdown menus: "Claude Agent".